The clinical protocol template in Anthropic's clinical-trial-protocol skill lists five example corrective actions or changes that might need to be considered after an unanticipated problem. A study might modify inclusion or exclusion criteria to mitigate the newly identified risks, or implement additional safety monitoring procedures. It might suspend enrollment of new participants or halt study procedures for enrolled participants. Informed consent documents might be modified to describe newly recognized risks, and previously enrolled participants might be given additional information about those risks.